Path-scoped rules in Claude Code are instruction files, kept in `.claude/rules/`, that load only when Claude works with files matching their scope. They are the way to shrink an overlong CLAUDE.md: move any instruction that matters for just one part of the codebase into such a rule. Imports written with `@path` syntax do a different job. They help organize a long CLAUDE.md, but its context cost stays the same, since imported files load together with the CLAUDE.md that imports them.